**Daily rows and range rounding in the Claude for Government Analytics API**

Daily rows (`time_bucket_width=1d`) in the Analytics API (beta) run from midnight to midnight UTC, no matter which offset the timestamps carry. The API rounds both `starting_at` and `ending_at` down: to midnight UTC for daily rows, and to the hour otherwise. To have today among the daily rows, set `ending_at` to tomorrow's date at `00:00:00Z`. On November 6, 2026, that would be:

```
starting_at=2026-10-31T00:00:00Z&ending_at=2026-11-07T00:00:00Z&time_bucket_width=1d
```